A developer at a podcast production company is filling in an internal inventory of Claude workspaces. One column records where each workspace's stored data lives. The organization has access to Enterprise Frontier Safeguards (EFS), so he is about to mark every row as covered, including a transcript-editing workspace that uses Anthropic-managed storage.

That row would be wrong. EFS, in beta, is Zero Data Retention for eligible organizations that use Claude's most capable models. It sends Sealed Safety Data, meaning encrypted copies of prompts and responses, to a bucket in the customer's own cloud account.

With Anthropic-managed storage, Anthropic is the one that stores the workspace's Sealed Safety Data, and for that reason such a workspace is not on EFS. He should check the storage arrangement of each workspace and mark the transcript workspace as outside EFS.